**Troubleshooting: cache writes jump on a long Claude Haiku 5.5 conversation**

A Messages API conversation on Claude Haiku 5.5 has passed 100,000 prompt tokens, and its `usage` fields suddenly show large prompt-cache writes where earlier turns mostly read. How much was written, and whether it repeats, points to the cause. The patterns below come from Anthropic's October 20, 2026 test of a roughly 101,000-token conversation with a 20,000-token system prompt, a breakpoint on that prompt, automatic caching, and the 5-minute cache. Claude Fable 5.1, Claude Opus 5.5, and Claude Sonnet 5.5 showed the same token patterns.

**About 20,000 read, about 81,000 written, once.** Check for a top-level effort change; on Claude Haiku 5.5 the test moved to `high`. Only the system prompt survived in the cache, and the request after it read the new prefix. A per-message effort change wrote nothing and read all 101,000 tokens.

**Nothing read, everything written, once.** Check for text added to the end of the system prompt. Just 25 tokens there forced a rewrite of all 101,000, after which the following request read the new prefix.

**Nothing read, everything written, again and again.** Check for a changing status line at the front of the system prompt. The first 25-token line rewrote the whole prompt, and a new line in that spot rewrote it all over again.

**What each pattern costs.** Above 100,000 prompt tokens, Claude Haiku 5.5 was billed at its long context prices. The prompt side of one request came to $0.063 for a system prompt edit and $0.052 for the top-level effort change, against $0.005 for a full cache read.